**The Create key dialog in the Claude Console has a field called "Linked account." What does it do, and what should I put there?**

That field decides which type of Developer API key you get:

| Linked account | Resulting key | When to use it |
| --- | --- | --- |
| Yourself | Personal key | A tool that only you run asks for a key |
| A service account | Service account key | A shared or unattended workload needs a key |
| **Not linked** | Workspace key (legacy) | Not for new integrations |

For example, a script on your own laptop gets linked to you, while a scheduled job that your team shares gets linked to a service account, so it keeps working when one person leaves. Service account keys can be created only by organization admins.